After long debugging sessions, a researcher named Aurelio likes to revisit the conversation record, but he hunts through folders every time to find the file.

A short Claude Code mod can print the location for him. `Stop` is the settings hook event that fires when Claude finishes responding, and a mod handles it as `classic.Stop`:

```javascript
on('classic.Stop', async ($, e, next) => {
  $.ui.log('Transcript saved at ' + e.transcript_path)
  return next(e)
})
```

Whenever a response ends, the path appears as a dim line in the transcript. Since the hook returns `next(e)`, it only observes: `Stop` hooks in his settings files keep running, and the turn ends as it otherwise would. If Aurelio is on a Team or Enterprise login or a managed machine, the built-in guard skips `classic.` hooks by default in a mod he installs.